**Claude pushes its commits thanks to our Stop hook. How do I get a resumed self-hosted session to pick up from those commits?**

Set `--push-outcome-on-release` on your runners. In a Claude Code self-hosted environment (public beta on Team and Enterprise plans), a resumed session then starts from the commits that Claude pushed to the session's branch. Set the flag on every runner in the environment, not on just some of them. The flag has limits, so review the troubleshooting guidance titled "Resumed sessions lose unpushed work". If your runners sit behind a self-hosted Agent Proxy, check the Git and GitHub limits that apply behind that proxy before you set the flag. The push itself still needs a git identity and push credentials.